**Choosing Claude Opus 5.6 in the PHP, Ruby and Rust SDKs**

A request that should run on Claude Opus 5.6, for instance a structured outputs request that holds the reply to a JSON schema, names the model differently by language. PHP code can use the model ID as a string with hyphens, `'claude-opus-5-6'`. Ruby code uses an uppercase constant, `Anthropic::Model::CLAUDE_OPUS_5_6`. Rust code imports `Model` from `anthropic::types::messages` and writes `Model::ClaudeOpus5_6`.

```php
$client->messages->create(maxTokens: 1024, messages: [['role' => 'user', 'content' => 'Hello']], model: 'claude-opus-5-6');
```

```ruby
client.messages.create(model: Anthropic::Model::CLAUDE_OPUS_5_6, max_tokens: 1024, messages: [{ role: "user", content: "Hello" }])
```

```rust
MessageCreateParams::builder().model(Model::ClaudeOpus5_6).max_tokens(1024).messages([MessageParam::user("Hello")]).build();
```